An analyst on a fashion retailer's quality assurance team is asked to define what "good enough" means for AI output in two upcoming trials, one writing listings and one answering shoppers.

Anthropic's Enterprise AI Transformation Guide for Retail lists three quality metrics for pilots. The first is 95% accuracy in product information. The second is customer service satisfaction matching or exceeding that of human agents. The third is brand voice consistency ratings.

Quality is one of six dimensions of success metrics in the guide, alongside adoption, efficiency, customer impact, revenue and margin impact, and satisfaction scores. The guide says metrics should be concrete, understood and accepted by stakeholders, and established before any pilot launches. The analyst would therefore write the 95% figure, the human-agent comparison and the brand voice ratings into the plan before either trial begins.